Hand-written requests to the Instance Metadata Service or to `IDENTITY_ENDPOINT` can be dropped if your Azure project already depends on the Azure Identity client library. The library works out which token endpoint applies on every Azure platform, and that covers Azure Kubernetes Service (AKS) with Entra Workload Identity too. For Claude API federation, pass the Microsoft Entra token it returns to your Anthropic SDK's identity token option, such as `identityTokenProvider` in TypeScript. Obtain that token with the scope `api://<APP_ID>/.default`, where `<APP_ID>` is the audience app registration's client ID, using `DefaultAzureCredential`.